For teams that keep their QA (quality assurance) work in Qase and want agentic quality analysis of it, the Claude marketplace lists a plugin that treats Qase as the system of record. The plugin reaches Qase through the Qase MCP server, which drives its work. It is called Quality Supervisor, and its marketplace page is claude.com/marketplace/plugins/quality-supervisor.